# Decision guide: credentials, regions and connectivity in the Anthropic TypeScript SDK

Each requirement below leads to the release of the Anthropic TypeScript SDK that first covered it. Choose the newest version among the ones that apply.

**How does the client authenticate?** Workload Identity Federation, interactive OAuth and auth profiles all reached the client in 0.93.0 (2026-05-04). If the OIDC (OpenID Connect) federation token exchange must target a particular workspace, choose 0.94.0 (2026-05-05) or later.

**Do Claude Managed Agents need credentials or deployments?** Vault validation was part of 0.95.0 (2026-05-06), which also brought multiagents, outcomes and webhooks to Managed Agents. Environment variable credentials and deployments came in 0.104.0 (2026-06-09).

**Does the project use Vertex in the EU?** The Vertex EU region was added in 0.88.0 (2026-04-10).

**Should headers come from the environment?** Setting headers via env became possible in 0.92.0 (2026-04-30).

**Does code need the workspace ID from a response?** Helpers for accessing the workspace ID in response headers shipped in 0.118.0 (2026-08-18).

**Are MCP Tunnels involved?** MCP is the Model Context Protocol, and the SDK added support for MCP Tunnels in 0.112.0 (2026-07-16). The 0.130.0 release (2026-09-30) still described MCP tunnels as a beta.

**Are limits or profiles needed?** Token budgets and `user_profiles` date from 0.90.0 (2026-04-16), and custom file size caps from 0.99.0 (2026-05-27).

As an example, a service that uses workspace-targeted federation, Managed Agents deployments and MCP Tunnels has minimums of 0.94.0, 0.104.0 and 0.112.0, so it selects 0.112.0 or later.